`traces` is a read-only attribute of the `anthropic_telemetry_destination` data source in the Anthropic Terraform provider, which is in public beta. It holds the settings an OpenTelemetry destination uses for the traces it receives. The attribute has four nested fields, all of them read-only: `content_mode`, a String; `enabled`, a Boolean; `endpoint_url`, a String; and `max_content_bytes`, a Number.